**Where each output of supplier-quote-request ends up**

The supplier-quote-request skill in the Claude for Manufacturing plugin produces several outputs for a supplier request for quote (RFQ), and they are delivered differently.

The default is to print each document in full in the reply, because a document only on disk has been neither seen nor checked. An extra copy may be saved as Word or Excel, never `.txt`.

| Output | Delivery |
|---|---|
| RFQ package | In the reply between `=== SUPPLIER RFQ PACKAGE — SENDABLE ===` and `=== END ===`, even if also saved. As a controlled document it uses the plant's own template, never the house style. |
| Response tracker | Kept in the `## Sourcing events` block on the Open work page, or printed and marked not saved. |
| Record handed to another skill | Saved and summarised, never pasted as raw YAML. |
| Bid comparison | Saved as `sourcing-output/bid-comparison.html`. |
| Supply Chain command-center page | An artifact the user places, holding the sourcing signal and the RFQ package. Nothing is written to a system. |

The bid comparison is the single report saved as a page instead of printed. It opens with the recommendation and next-step question, followed by the table with its Readiness column, the drafts expanded, and the detail. The reply then carries a short summary and every draft in full. With no way to write a file, the whole comparison is printed in the reply.

The tracker lists due date, sent status per the buyer, response and computed days past due for each supplier, and shows a quiet supplier as `no response`.

The command-center page closes the plugin's Chain 5, whose Quality-side page comes from the `root-cause-capa` skill, so one run gives two pages for separate audiences.